The token file is already on the server, but Omar, a contractor setting things up for a real-estate firm, can't see how the proxy would learn where the file is or which service the token belongs to.

The self-hosted Agent Proxy for Claude Code gets both answers from its secrets file, `secrets.yaml`. Each entry is keyed by its id, the name later entered on claude.ai. `material` says where the value is, and `allowed_hosts` lists the hosts it may go to. On a Linux VM, Omar's entry names the stored file:

```yaml
example-api-token:
  material: file:/etc/agent-proxy/secrets/example-api-token
  allowed_hosts: [api.example.com]
```

If the firm ran the proxy in Kubernetes, `material` would name the path where the pod mounts the Secret:

```yaml
example-api-token:
  material: file:/etc/agent-proxy-secrets/example-api-token
  allowed_hosts: [api.example.com]
```